**I organized our Claude Desktop registry settings into tidy subkeys under `Policies\Claude`, and now none of them apply. Why?**

Claude Desktop on third-party (3P) never reads registry subkeys. On Windows, every value has to sit directly under the policy key: `HKLM\SOFTWARE\Policies\Claude` for machine policy or `HKCU\SOFTWARE\Policies\Claude` for user policy. Move the values out of your subkeys and up to that level.

While you're recreating them, use `REG_SZ` as the value type. For boolean and integer keys, `REG_DWORD` is accepted as well and is read as its decimal value. Configuration takes effect at launch, so fully quit and reopen the app once the values are in place.